**Where did the prompts in the Claude Code prompt library come from? I assumed users had submitted them.**

They come from Anthropic's own material. The Claude Code prompt library, a page of copy-paste prompts tagged by task and role, bases its prompts on patterns from four published Anthropic resources:

1. Common workflows, which has step-by-step guides for the core tasks.
2. Best practices, which covers prompting patterns and project setup.
3. "How Anthropic teams use Claude Code", which describes real workflows from engineering, product, design, and data teams.
4. The Scaling agentic coding guide, which is the enterprise adoption guide.

If a prompt in the library interests you and you want the fuller background, those four are the places to read next.